A marketing analyst works with Claude Code in a local session of the Claude desktop app. She started a long campaign report through a claude.ai connector, and partway through the job needs her to choose a date range.

That job is an MCP task, work that the connector's Model Context Protocol (MCP) server runs on its own. When a claude.ai connector's task asks a question in a local desktop app session, a card appears, and she answers on that card without opening a terminal.

Sometimes a session can't show the question at all. In that case the desktop app asks the connector's server to cancel the task.

Connector tasks in the desktop app require Claude Code v2.1.331 or later, a session that fetches feature flags, and Claude Desktop v18.57950.2 or later.